**Q: Every example in our codebase configures the Vertex client with `location`. A reviewer told me to change it. To what, and why?**

Change it to `region`. In version 0.52.0 of the Anthropic PHP SDK (2026-09-28), the Vertex client began accepting `region`, and the same release deprecated `location`. Your reviewer is steering you away from the deprecated name.

Check the installed version before you rename anything, because `region` support started with 0.52.0. On that version or later, write `region` in new code and move existing uses of `location` over to it. This change was specific to the SDK's Vertex client.